**Turning Allow local MCP servers back on**

**Allow local MCP servers** is the Enterprise Admin Console switch, on the **Connectors** page, that governs whether Claude Code starts the local (stdio) MCP servers that developers, projects, and plugins add. Turning it back on doesn't override the JSON on the **Claude Code** page. That JSON still applies, so a local server that isn't on its `allowedMcpServers` list stays stopped even with the switch on.